A keep-alive request, also called a pre-warming request, refreshes the lifetime of a Claude prompt cache entry. It repeats the previous Claude API request with `max_tokens` set to 0 and `stream` dropped, leaving every byte of the prefix unchanged. No output comes back, and the cost is little more than the cache read. In cURL, with the prior body saved to a file:

```bash
jq '.max_tokens = 0 | del(.stream)' last_request.json | \
  curl https://api.anthropic.com/v1/messages \
    -H "x-api-key: $ANTHROPIC_API_KEY" \
    -H "anthropic-version: 2026-10-21" \
    -H "content-type: application/json" \
    --data-binary @-
```